A reviewer at a customer-support chatbot vendor changes his mind about a verdict after Anthropic has marked the matter finished. The developer offers to overwrite the answer file, expecting that a fresh upload will restart the review.

That upload would do nothing. In Enterprise Frontier Safeguards (beta), a Safety Case asks a team to investigate a set of messages, and the team can answer with a response file, at `review-responses/<case_id>.json` in Amazon S3. After a Safety Case closes it doesn't reopen, and any response file written afterward is ignored.

The window for edits can be short. Anthropic counts the first valid response that it reads, and that response can't be changed later. Replacing the file works only until then. The review tool should collect final sign-off before writing the file, and it should disable uploads when the Safety Case file shows `status.type` as `closed`.